A bookkeeping freelancer, Marisol, pastes paragraphs into her prompt explaining which Python helper functions exist, hoping the model will ask for them in a format she can parse.

The Claude Messages API has a dedicated format for this, the tool definition. Each one is an object with a `"name"`, a `"description"` and an `"input_schema"`. The schema has `"type": "object"`, a `"properties"` object in which each input has a `"type"` and a `"description"`, and a `"required"` list naming the mandatory inputs. An adding tool looks like this in Python:

```python
tools = [
    {
        "name": "calculator",
        "description": "Adds two numbers",
        "input_schema": {
            "type": "object",
            "properties": {
                "num1": {"type": "number", "description": "first number to add"},
                "num2": {"type": "number", "description": "second number to add"},
            },
            "required": ["num1", "num2"],
        },
    },
]
```

To offer several helpers, Marisol adds one definition per helper to the list and passes it in the `tools` parameter of `client.messages.create`, as `tools=tools`.